**Do I have to max out my Claude usage before the Fable reset from the 5.2 launch will work? And how do I trigger it?**

There's no need to hit a limit first. A Fable limit reset from the Claude Fable 5.2 launch offers can be used at any point before it expires. Under Limit resets, select "Reset for free," and the usage you've spent on Fable models is restored right away.

A used reset can't be undone, so check how much Fable usage you've spent in Settings > Usage first. Resets on Pro plans and standard Team seats expire November 16, 2026 at 11:59 pm PT. Those on Max, Ultra, and eligible premium seats expire March 8, 2027 at 11:59 pm PT.